A novelist keeps each chapter of her manuscript as a separate file in one folder. She wants Claude to work with those files directly instead of having her paste chapters in, and she wants to decide which folder it works in.

The Filesystem server is the match. It is a current official reference server for the Model Context Protocol (MCP), whose servers give language models secure access to tools and data sources. Filesystem provides secure file operations with configurable access controls. In Claude's configuration, under `mcpServers`, she runs it with `npx` and passes her manuscript folder as the allowed path after the pinned package name `@modelcontextprotocol/server-filesystem@2.4.1`. She should check npm for the current version and update the pin when a security fix is released; the pin does not cover dependencies.